**`claude doctor` and `claude update` hang before v2.1.214**

`claude doctor` and `claude update` both scan shell configuration files such as `~/.zshrc` and `~/.bashrc` for an outdated `claude` alias. In Claude Code versions before v2.1.214, a directory sitting at one of those scanned paths made both commands hang. The two looked different when stuck: `claude doctor` printed nothing at all, while `claude update` stopped right after printing `Checking for updates`. The same directory also left the System diagnostics section of `/status` blank.